Only the host can control cloud recording of a session in the Zoom Video SDK for Web, per the Zoom plugin's video-sdk/web skill. An app follows the recording's status by subscribing to `recording-change` and reading `payload.state`. Beginning a recording is an awaited call to `startCloudRecording()`, and ending it is an awaited call to `stopCloudRecording()`. Those two methods live on the recording client, which comes from `client.getRecordingClient()`.

```javascript
const recordingClient = client.getRecordingClient();
await recordingClient.startCloudRecording();
```